**Printing the answer whether or not the model thought first**

A script that prints replies from Claude Sonnet 4.6 should behave the same for a response with thinking and for one without. Under the Claude API's extended thinking, a thinking block opened each assistant turn, so code could rely on its presence. Adaptive thinking removes that guarantee. The dependable approach in Python is to loop over every block and test `block.type`, where `response` is the result of `client.messages.create`:

```python
for block in response.content:
    if block.type == "text":
        print(block.text)
```

The loop prints text blocks wherever they fall.